**Q: I'm adding a helper to anthropic-sdk-rust and it has a new way to fail. Should I define a fresh error type for it?**

Probably not. The repository's contributor guide, CLAUDE.md, covers this in its rules that every client library shares, and it says to reuse the existing error types before you add one. A family of related failures can have its own type, so a new type is allowed when that describes your case.

Whichever you choose, a failure that a caller may want to handle separately needs a type or value the caller can match on, and it should follow the SDK's existing error design. If your helper's failure comes from another error, keep that original error as the cause.